**I figured RailCore's travel-day skill in Claude only applies on the actual date of my train, so there's no point mentioning a trip that's tomorrow. Is that so?**

Not quite. The `travel-day` skill in the RailCore plugin does help a passenger on the day they travel on an Indian Railways train, but it is meant to be used when someone says they are travelling today or tomorrow. A trip the next day therefore falls within what it is for. It is also meant for when someone asks where their train is. The skill works from your PNR, the record that identifies your booking, and uses RailCore to help you.